A developer porting a concert-setlist archive's login wants the server to submit Claude sign-in values ahead of the redirect, and needs to know which parts of the request stay constant.

The call is a pushed authorization request in Sign in with Claude (beta): a `POST` to `https://auth.claude.com/v1/oauth/par` with a JSON body. No SDK covers `auth.claude.com`, so it is made over plain HTTP calls. In Python, the body starts like this:

```python
body = {
    "response_type": "code",
    "client_id": CLIENT_ID,
    "redirect_uri": REDIRECT_URI,
    "scope": "openid email",
    "state": state,
    "nonce": nonce,
    "code_challenge": code_challenge,
    "code_challenge_method": "S256",
}
```

The three literals are `"code"`, `"openid email"` and `"S256"`. `CLIENT_ID` and `REDIRECT_URI` are the app's own values, while `state`, `nonce` and the challenge are generated on each click. An app that authenticates with a client assertion adds `client_assertion_type` and `client_assertion`; a public client omits them.